**Q: I invoked a skill in my Claude Code conversation, then handed a task to a subagent, and it acted as if it had never seen the skill. Don't subagents inherit that?**

They don't. A subagent, the agent you delegate a task to, starts with a fresh, clean context, so the skills you already invoked in the main conversation aren't visible to it. The exception is a fork, which begins with a copy of your conversation. Starting fresh doesn't cut a subagent off from skills entirely: it can still find and invoke them through the Skill tool, provided it has that tool. To have particular skills present from the start, define a custom subagent and list them in its `skills` field.